Creating a project in Zoho Projects, changing it, trashing it and bringing it back each correspond to a tool Claude can call: `createProject`, `updateProject`, `trashProject` and `restoreProject`. For reading, `getAllProjects` retrieves all projects and `getProjectDetails` retrieves a project's details. Together these make up the six project tools of the Zoho Projects plugin, which the Claude marketplace lists as "Zoho Projects MCP for Task & Project Automation".